**Do I `await` `client.messages.stream()`?**

*Habit says every network call gets an `await` in front. Is that how the Claude API TypeScript SDK's stream method works, and what do I do with whatever it returns?*

Assign it directly, with no `await` on the call. `client.messages.stream(...)` hands back a stream, and the asynchronous part is the iteration, written with `for await`:

```typescript
const stream = client.messages.stream({
  model: "claude-opus-5-6",
  max_tokens: 64000,
  messages: [{ role: "user", content: "Write a story" }],
});

for await (const event of stream) {
  console.log(event.type);
}
```

Each pass through the loop gives you one event object, not a plain string. Its `event.type` tells you what kind it is: `content_block_start` marks the beginning of a block, for instance, and `content_block_delta` carries an incremental piece of content. Branch on that field with an `if` or a `switch` to pick out the events you need.